**Q: We've used the same memo and deck formats for years. If Hebbia drafts something for us, will it come out in a generic template that we have to rework?**

According to Hebbia's Claude Marketplace listing, the drafts follow your team's format and use your prior work. The listing calls this capability "Work product," and it generates five kinds of material: pitches, memos, models, reports, and decks. Both your memos and your decks are covered.

Note the listing's wording on how finished the output is: it says Hebbia generates "first drafts" of these items. Hebbia is a financial services AI platform, powered by Claude, for teams in banking, investing, and advisory.